How can a growing agent history be reduced on Claude Fable 5.2 without a rejected request? Cutting or rewriting old messages in harness code is risky, because thinking blocks after the edited point become invalid under preserved thinking and the Messages API, by default, turns the request away. Two approaches avoid that failure. The first is context editing. The second is compaction, provided that the turns from before the summary are not retained after it.